API tracing and SDK tracing are two sources of OpenTelemetry spans for Managed Agents, and they record different things. API tracing covers the session and the work that the agent does in it, including model requests and the tools that the API runs. SDK tracing, emitted by the Anthropic SDK inside your application, covers the requests that your code sends, such as events sent to a session. Visibility into the agent's own activity comes from API tracing.